Choosing between 0.5× and 1.5× is the most common error in unpaid-overtime math, according to the wage-hour-qa skill (employment-legal plugin, Anthropic's claude-for-legal repository). The answer turns on pay posture, meaning whether straight time was paid for the overtime hours. If those hours went entirely unpaid, the amount owed is 1.5 × regular rate × OT hours. If straight time covered all hours but no premium was added, only the half-time premium of 0.5 × regular rate × OT hours is due, per 29 C.F.R. §778.110(b). Claude is told to name its assumed posture before it computes.